**Why to update the old device before exporting**

A session whose attached files add up to more than 100 MB can have all of them left out of the zip file when moving to a new device. The same can happen to a session's output files or to a project's files. The cause is an old app version on the device that creates the file, and the fix is to update that device first. In Claude Desktop on third-party (3P), this export behavior applies to versions earlier than 6.6395.0.